Tomás has just joined a team that builds on Claude, and he learns poorly from reading alone. He wants something he can run, change and run again to see what Claude can do.

A reference answer in the Claude Cookbook guide on retrieval augmented generation (July 2, 2024) names two interactive ways to learn Claude's capabilities. The first is the Claude Cookbooks, which are interactive Jupyter notebooks. The second is the Developer Console, which includes a prompt generator tool.

If Tomás wants to work through code, he can open a Cookbook notebook. The retrieval augmented generation guide is itself one example. It builds a question-answering system over the Claude Documentation and needs API keys from Anthropic and Voyage AI. If he would rather begin with prompts than with notebooks, the Developer Console and its prompt generator tool are the place to start.